**When a missing spending cap doesn't mean "unlimited"**

Ingrid administers Claude for a company on a Team plan. An in-house dashboard written with the TypeScript Agent SDK shows an infinity symbol next to several employees' monthly spending limit, and she asks the developer whether that is accurate.

The dashboard reads `extra_usage.monthly_limit` from `SDKUsageReport`, the structured form of the `/usage` report, where `rate_limits.extra_usage` describes usage-credits spend and cap for the billing period. A `null` there says only that this account has no spending cap of its own. On Team and Enterprise plans, an application shouldn't render that `null` as unlimited.

The developer swaps the infinity symbol for the wording "No individual cap on this account", and keeps showing a number whenever `monthly_limit` has one, converted from minor units (cents for USD). `SDKUsageReport` is experimental and is exported by Agent SDK v0.3.273 and later.